# Decision guide: does this request belong to `tres-invoice-bill-matching`?

The `tres-invoice-bill-matching` skill in the TRES Finance plugin for Claude Code closes an ERP invoice or bill against a TRES ledger transaction. The ERP is the connected accounting system, such as Xero, QuickBooks Online or NetSuite. Some neighboring requests stay within the skill, and others the skill tells Claude to redirect politely.

**The user has another item to match.** This stays. The last step, Step 7, has Claude ask "Match another transaction or invoice/bill? (y/n)". A yes returns to Step 2, and Step 1, the ERP connection check, is skipped because the session's cached ERP is kept. A no ends with "Done. Closed {n} item(s) this session."

**The user wants a match reversed.** This also stays. When the user asks, the `manualUnmatchSubtransactions` mutation undoes the match.

**The user wants many transactions matched to many invoices or bills at once.** Bulk, many-to-many matching is not yet supported by this skill.

**The user wants to send a payment.** `sendBillPayment` and `sendInvoicePayment` belong to a separate workflow.

**The user wants to connect or revoke the ERP.** That work goes to the `tres-settings-management` skill.

**The user wants a transaction explained in narrative form.** The skill for that is `tres-tx-story`.

**The user has an explorer link to bring into the ledger.** The request goes to `tres-explorer-tx-to-ledger`.